**Q: We list and invite members of account-level Zoom Team Chat channels with the plain scopes. I assume removing members has a plain scope too?**

It doesn't, for the account-level endpoints. The granular OAuth scope tables in the Zoom plugin of Anthropic's knowledge-work-plugins repository show only `team_chat:delete:member:admin` for removing a member. That same admin scope is also the only one shown for batch removing members from a user's channel, so both removal endpoints share one string.

Your other two calls do come in both forms. Listing channel members accepts `team_chat:read:list_members` or `team_chat:read:list_members:admin`, and inviting channel members accepts `team_chat:write:members` or `team_chat:write:members:admin`. The invite scope uses the plural `members`, and the removal scope uses the singular `member`.